A new hire in a logistics company's finance team is told that a coworker sent him a handy add-on for Claude and that the company supplies a few of its own. He expects to dig through a long public catalog to locate them.

The place to look is the top of Claude's Plugins page, which brings plugins, skills, and connectors together. A section called Your plugins sits above the plugins available for browsing, and it includes both plugins from your organization and plugins shared with you. He clicks "Plugins" in the sidebar and checks that section first. Because he's on a company account, timing matters: the page rolls out gradually to Team plans from November 30, 2026, and to Enterprise plans in the following weeks, while Free, Pro, Max, and Ultra already have it.